The stats panel in the Claude desktop app's Hardware Buddy window is filled by polling the connected device with `{"cmd":"status"}` every couple of seconds. In reply, `{"ack":"status","ok":true,"data":{...}}` can carry `name`, `sec`, `bat` (`pct`, `mV`, `mA`, `usb`), `sys` (`up`, `heap`) and `stats` (`appr`, `deny`, `vel`, `nap`, `lvl`). Fields the device lacks may be left out. A value such as `"mA": -120` signals charging, because `bat.mA` is negative while charging. This reply is the status response of the Hardware Buddy BLE Protocol.